A developer may expect cached content to drop out of later Claude API requests, but the full conversation is still resent on every turn. The savings come from repricing. Tokens that are already cached bill at the cache-read rate of the model in use, a small and model-dependent fraction of the base input price they would otherwise incur. This repricing of resent content is what prompt caching does for an agent loop.